**Removing a saved host key with `ssh-keygen -R`**

```bash
ssh-keygen -R "<name>" -f <file>
```

This command removes a saved host key. While troubleshooting Claude Desktop SSH, run it when a fingerprint in `ssh -v -S none` output doesn't match the machine's own or can't be checked, and don't connect again. Take `<name>` from the `Host '<name>' is known` line and `<file>` from the `Found key in <file>:<line>` line beneath it. If your host keys are kept in several files, remove the key from each one. Tell whoever manages your computer about any file that you can't change.